**Decision guide: where a Claude Office add-in setting should live**

An admin configuring the Claude Office add-in with the claude-for-msft-365-install plugin chooses among the manifest, the bootstrap endpoint and, for a limited set of keys, extension attributes on Anthropic's Entra app. The bootstrap endpoint is an HTTPS URL (`bootstrap_url`) that the organization hosts, and its per-user JSON overrides manifest values for that user.

**Should everyone get the same value?** Put it in the manifest. `inference_headers` (extra gateway headers), `disabled_features` (locked features) and `available_models` (the model picker override) each apply a single value org-wide when set there.

**Should the value differ by user?** Serve it from bootstrap. That is the place for per-user values of those three keys, and `disabled_features` is a JSON array there instead of the comma-separated list used in the manifest. Extension attributes are not an option for `disabled_features`, because Anthropic's Entra app doesn't carry it.

**Should the rule depend on the document?** Use `access_policies`, an array of allow/deny statements, and give the statement a `resource`. Documents are matched by Purview sensitivity label, and the open document can also be matched by file path. Omit the `resource` and the statement applies everywhere, just as a `disabled_features` entry would. This array blocks the add-in on documents with one label:

```json
[{"effect":"deny","action":"addin.access","resource":{"type":"open_file","identifiers":[{"type":"mip_label_guid","equals":"<guid>"}]}}]
```

**Where does that policy go?** Either the manifest or bootstrap. Anthropic's Entra app carries eight keys as extension attributes, and `access_policies` is not one of them. An attribute is also capped at 256 characters, which more than one statement soon outgrows.